On a freshly installed Linux laptop, a computer science student starts configuring his video chat class project, and the setup step halts because a system library can't be located. He hasn't compiled a single line yet.

His project uses the Zoom Video SDK for Linux, and the message comes from CMake, the tool that configures the build: "Could not find glib-2.0". The Zoom plugin, a partner-built Claude plugin in Anthropic's knowledge-work-plugins repository, lists this among the CMake errors in its "Common Build Errors" guide. According to that guide, the fix is to install the GLib development package with apt:

```bash
sudo apt install -y libglib2.0-dev
```

The error names `glib-2.0`, while the package to install is called `libglib2.0-dev`. That single command is the whole fix the guide gives for this message.